Paths 1 and 2 of the `/matter-intake` conflicts gate, in the litigation-legal plugin of Anthropic's claude-for-legal repository, apply when the conflicts status is `not-run`. Path 1 pauses the intake until the user returns with `status: cleared`, or `status: waived` with a rationale. Path 2 marks conflicts pending and captures who is running them, when they are expected back and which entities are being checked. Path 2 is allowed only when Conflicts clearance in the practice profile (`CLAUDE.md`) declares parallel intake acceptable.